The Company profile section opens the practice profile template of `ai-governance-legal`, the AI Governance plugin in Anthropic's claude-for-legal repository. It records the company's AI role as Builder, Deployer or Both. Where applicable, a builder profile notes the type of AI built, the customer segments, whether models are trained or fine-tuned, and whether AI makes consequential decisions. A deployer profile, likewise filled in only if it applies, covers the AI tools in use, where AI touches the product or operations, and the vendor relationship owner.